After updating Claude Code to 2.1.207, a game developer found that two things she had configured inside her project folder no longer took effect: her auto mode configuration and the option values for a plugin.

Claude Code 2.1.207 stopped reading both from files that live in the repository. Auto mode, one of Claude Code's permission modes, no longer reads `autoMode` from `.claude/settings.local.json`, which is repo-resident. She should move that setting to her user file, `~/.claude/settings.json`.

Plugin option values are stored under `pluginConfigs`, and since 2.1.207 they are no longer read from the project-level `.claude/settings.json`. Only three places are honored for them: user settings, settings passed with `--settings`, and managed settings. Moving her `pluginConfigs` values into one of those three places makes Claude Code use them again.